**With deck-refresh, is the approval step just a yes or no on the whole batch of changes?**

No, you get three choices. Anthropic's deck-refresh skill (pitch-agent plugin) describes the update as "a destructive operation on a deck someone spent time on", so in Phase 3 Claude shows the full change list, formatted to be scannable, before editing anything. It then asks for approval with `ask_user_question`. You can proceed as shown, proceed but skip the flagged items, or revise the mapping first. Flagged items are figures that may be derived from a changed number but are not in your mapping, and the mapping is the set of old-to-new values being swapped.